A library author named Noor is writing a validator for Model Context Protocol (MCP) tool definitions. She has been guessing at which schema flavor to check against and what a tool may be called.

Five Specification Enhancement Proposals (SEPs), the documents that propose major MCP changes, cover schemas, naming and metadata. Each is Standards Track and Final:

- SEP-1613 establishes JSON Schema 2020-12 as the default dialect for MCP (created 2025-10-06).
- SEP-2106 has tool `inputSchema` and `outputSchema` conform to JSON Schema 2020-12 (2026-01-06).
- SEP-986 specifies the format for tool names (2025-07-16).
- SEP-973 exposes additional metadata for implementations, resources, tools and prompts (2025-07-15).
- SEP-1319 decouples the request payload from the RPC methods definition (2025-08-08).

For the dialect question Noor reads `/seps/1613` and `/seps/2106` on the MCP docs site, and for naming she reads `/seps/986`.